Nobody on a hotel group's operations team remembers whether one property's Slack workspace chose its own Claude model or picked it up from the company-wide defaults. The `include_inherited` argument of `anthropic_beta_claude_tag_slack_workspace`, a data source in the Anthropic Terraform provider, settles the question.

When `include_inherited` is `true`, `settings` holds what applies in the workspace once the organization's Slack defaults are taken into account, and every member of `sources` names the level a value comes from. When it is `false` or left out, `settings` holds only what the workspace itself stores.

```hcl
data "anthropic_beta_claude_tag_slack_workspace" "property" {
  find_one_by = {
    slack_workspace_id = "T0123ABCD"
  }
  include_inherited = true
}
```

The team then reads `settings.model` for the value and `sources.model` for the level it comes from.